**A two-season contract for ski rental kiosks**

"Will the assistant still run next winter, and the one after?" The owner of a ski rental chain asks this before signing with the contractor who built her boot-sizing kiosks on three Claude models. The contractor has only been assuming that each model lasts a few years.

He doesn't need to assume. Claude Platform records retirement commitments for every Claude model on its "Model deprecations" page, at https://platform.claude.com/docs/en/about-claude/model-deprecations. Because the page covers all Claude models, one visit handles all three.

For Claude Fable 5 (`claude-fable-5`), released June 9, 2026, the commitment is retirement not sooner than June 9, 2027. That date is the earliest possible retirement, so it isn't an announced shutdown day, and it promises nothing beyond itself. The contractor notes the commitment for each model and budgets migration time for the second season.